Whether a Model Context Protocol (MCP) server connects to Claude Code on revision 2026-07-28 depends first on its answer to a question. Claude Code asks stdio, HTTP, and claude.ai connector servers if they support that revision, adopts it where they do, and uses the older handshake for the rest. A feature flag fetched by Claude Code also lets Anthropic hold one particular server on the older handshake or off its notification stream. The asking belongs to the v2 client runtime (Claude Code v2.1.323 or later uses only this runtime) when it isn't in the compatibility mode that `MCP_SDK_GENERATION=v1` turns on.